Two breakout room error codes in the Zoom Windows Meeting SDK concern uploading the breakout room (BO) list, and they describe different states. An upload still in progress is reported as code 4, whose name is `BOControllerError_BO_LIST_IS_UPLOADING`. An upload of the BO list that has failed is reported as code 5, under the name `BOControllerError_UPLOAD_FAIL`.